Taking an agent past what one well-crafted prompt can achieve is the subject of an on-demand session on tool integrations for Claude in Microsoft Foundry hosted on Azure. Workflows are constructed from scratch, with attention to which setup choices carry the most weight and how to make them correctly at the outset. Amanda Wong of Anthropic's Applied AI team and Haoran Cheng, a Product Manager at Microsoft, are the featured speakers. The webinar's title is "Claude in Microsoft Foundry: Tool Integrations in Practice."